**Decision Guide: Defending a Trial Design**

When Claude drafts Study Design (about 150 lines) with the clinical-trial-protocol skill from Anthropic's anthropics/healthcare repository, it produces four subsections: 4.1 Overall Design, 4.2 Scientific Rationale for Study Design, 4.3 Justification for Dose and 4.4 End of Study Definition. Subsection 4.2 explains why each design choice was made, and the grounds that the skill offers depend on the choice.

- **If the trial is a randomized controlled trial (RCT),** argue that it is the gold standard for efficacy, a regulatory requirement or ethically justified.
- **If it has a single arm,** point to a rare disease, the lack of a standard comparator, ethical considerations or regulatory precedent, and cite similar trials.
- **If the control is placebo,** show that no effective treatment exists, or that the design gives placebo plus standard care.
- **If the control is an active comparator,** explain that it is the current standard of care or a regulatory preference.
- **If the endpoints are subjective,** justify blinding as a way to minimize bias.
- **If the endpoints are objective,** an open-label design, in which treatment assignment is not concealed, can be acceptable.
- **For the study's duration,** rely on expected time to effect, the natural history of the disease and similar trials.

Two of these choices connect to the primary objective and endpoint, which appear in a separate table. The skill wants the objective stated as a clear hypothesis, for example "To evaluate the efficacy of [intervention] compared to [control] in [population]", and that wording names the control. The primary endpoint has to be specific, measurable, clinically meaningful and regulatory-acceptable, with support from similar trials, FDA guidance found in the Step 1 research and its clinical meaning.

According to the skill's README, a generated protocol does not replace an FDA Pre-Submission meeting.